Every extra setting in a bike-share support chatbot's Claude API calls is something the two-person team must maintain, and they suspect one of their speed fixes is dead weight. The removal check of a measured latency search, a staged comparison of many speed changes on an eval, settles that. The team takes the winning setup, called a result, switches off a single kept change and measures again, repeating this once for each change. The movement in seconds, quality and cost per task is that change's share, so the check shows what each fix contributes. It trims the result as well. When taking a change away alters nothing measurable in what that change targets, the change comes out of the result, since fewer changes is better. The team ends with a shorter list and a measured share beside each remaining entry.